The `client` passed to `ShoppingAgent` or `MerchantAgent` in anthropics/commerce-agents carries every call the agent makes. That covers the turn loop (`messages.stream`, or `beta.messages.stream` when server-side clearing of tool results is on), memory extraction, and the merchant's analysis delegate (`messages.create`). Any async client in the `anthropic` package fits. The parameter is annotated `AsyncAnthropic`, so a type checker needs a `cast` for platform classes such as `AsyncAnthropicVertex`.

```python
from anthropic import (
    AsyncAnthropic,
    AsyncAnthropicBedrockMantle,
    AsyncAnthropicFoundry,
    AsyncAnthropicVertex,
)
```